A platform administrator at a game studio routes Claude Code through an LLM gateway and sets `CLAUDE_CODE_DISABLE_EXPERIMENTAL_BETAS` for everyone. He still wants the server to check the tool calls that his developers' sessions make in auto mode.

The setting he needs is `CLAUDE_CODE_AUTO_MODE_SERVER=1`. Claude Code 2.1.319 (November 6, 2026) changed auto mode behind an LLM gateway so that this value turns on the server-side check even while `CLAUDE_CODE_DISABLE_EXPERIMENTAL_BETAS` is set.

Where the value goes depends on where the first variable lives. If managed settings set `CLAUDE_CODE_DISABLE_EXPERIMENTAL_BETAS`, those managed settings must also set `CLAUDE_CODE_AUTO_MODE_SERVER=1`. This administrator distributes the first variable through managed settings, so he adds the `1` there rather than asking each developer to export it in a shell.